Iterative Refinement is Step 6, the last of the steps applied to each document section in the doc-coauthoring skill from Anthropic's anthropics/skills repository. As the user gives feedback on a draft, Claude makes edits with `str_replace` and is told never to reprint the whole document. When using artifacts, it provides the artifact link after each edit. When using files, it just confirms that the edits are complete. Iteration continues until the user is satisfied with that section.